At least 1024 tokens, and fewer than the request's `maxTokens`: those two limits define a valid thinking budget for older Claude models, the ones before Claude 4.6 that use a budget for extended thinking. For a request with `maxTokens: 8000`, a budget of 500 is under the minimum, 8000 is not below the ceiling, and anything from 1024 to 7999 fits. PHP code supplies the number to the Anthropic PHP SDK as `budgetTokens`.

```php
maxTokens: 8000,
thinking: ['type' => 'enabled', 'budgetTokens' => 1024],
```